**I keep some cert files in my working folder. The Helm check for moving a Claude Enterprise MCP tunnel to a CA that setup added only reads from the cluster, so they're safe, aren't they?**

Not if one of them is called `ca.crt`. The check begins by decoding the stored certificate authority (CA) certificate from the `mcp-tunnel` Secret and redirecting it to a local file:

```bash
kubectl -n mcp-tunnel get secret mcp-tunnel -o jsonpath='{.data.ca\.crt}' | base64 -d > ca.crt
```

An existing `ca.crt` in the current directory gets overwritten. Move your file or run the command from another directory if you want to keep it. The written file is what `openssl verify` then receives through `-CAfile ca.crt`. For research preview tunnels, the procedure applies on release 3.0.0 or later only.